Single-word captions belong to the `tiktok` preset of `quickdesign video subtitle`, which shows 1 word per line for UGC (user-generated content) creator videos and vertical reels. The `minimal` preset serves a different aim, a clean and professional look with 8 words per line and animation off. Cutting `minimal` down to one word would defeat that aim, which is why the QuickDesign skill (anthropics/claude-plugins-community repository) tells Claude not to combine `--style minimal` with `--words-per-line 1`. A request for "single word pop" maps to `tiktok`:

```bash
quickdesign video subtitle ./final.mp4 \
  --style tiktok \
  -o ./final-subbed.mp4 --wait
```